Claude Cowork is a version of Claude, Anthropic's AI model, that acts on a person's behalf. It has three capabilities. It reads and writes files on the user's computer, it uses the work apps that the user has connected, and it runs tasks that take multiple steps. Because it can write files as well as read them, Claude Cowork works directly with material stored on the user's machine.